**Delete File in the Claude Files API**

Delete File is the Claude Files API operation that removes a file. It uses the DELETE method, and the file's ID fills the `{file_id}` placeholder in the path:

```
DELETE /v1/files/{file_id}
```

Get File Metadata uses this same path with GET, so the method is what makes the request a deletion.